**Which line throws when Claude's tool JSON is unreadable?**

*Writing my own streaming loop in Python against the Claude API, with `eager_input_streaming: True` on my tools. I like narrow `try` blocks. How narrow can this one be?*

It has to be wide enough to contain the event loop. When tool-input JSON cannot be parsed at all, the Python SDK raises `ValueError` from the stream iterator, so a guard placed only on `get_final_message()` misses it.

```python
try:
    with client.messages.stream(
        model="claude-opus-5-6",
        max_tokens=64000,
        tools=tools,
        messages=messages,
    ) as stream:
        for event in stream:
            ...
        response = stream.get_final_message()
except ValueError:
    ...  # re-issue the turn, with a retry cap
```

API errors are not `ValueError` and propagate past this handler. Truncated or malformed input can still parse without raising, so check `stop_reason == "max_tokens"` and validate the input too.